**When Claude says "we talked about this before," how can I tell which conversation it's pulling from?**

Check the citations. When Claude refers to earlier conversations through chat search, its feature for looking through your past chats, it shows citations that link back to the original chats, so you can open them and read the context yourself. Alongside the citations you get the option to delete specific conversations.

Chat search is available on paid plans (Pro, Max, Ultra, Team and Enterprise) on the web, Claude Desktop and Claude Mobile, and each search shows up in your current chat as a tool call. Deleting a conversation doesn't remove any memory entries that were generated from it.